**Shortening names so Claude Code can send an MCP tool**

Renaming a server from `analytics-database` to `db` in your MCP configuration shortens the full names, such as `mcp__<server>__<tool>`, of its tools in Claude Code. After the rename, permission rules, hook matchers and anything else referring to the server or its tools by the old name need updating. If you maintain the server, trimming the tool's own name works too. A plugin-bundled server adds the plugin name to the full name, and its maintainer is the person to ask for a shorter server or tool name. Each route addresses the API's 128-character tool name limit.